**Sealed Safety Data storage during a bucket change**

**Sealed Safety Data storage** is the Claude Console setting where you select your new bucket when moving Enterprise Frontier Safeguards (EFS, beta) workspaces off an old Amazon S3 bucket. Create and connect the new bucket first. Then, for each workspace on the old bucket, select the new one there and save. Taking the old bucket off beforehand can send new Sealed Safety Data to Anthropic-managed storage.